Writing an internal wiki entry on options for a board-game rules assistant, an engineer reaches the row for letting Claude Sonnet 5.5 consult a smarter model mid-answer. Two cells are blank: release status and data handling.

That row describes Claude Platform's advisor tool, in which an executor model gets strategic guidance from an advisor model. Its status is beta, on select models. It is eligible for zero data retention: on `/v1/messages`, advisor output is returned in the API response and nothing is stored server-side afterward. The entry needs one exception. Covered Models such as Claude Opus 5.6 require 30-day data retention unless the organization qualifies to use them with zero data retention, and this applies when the Covered Model is the advisor. A request that doesn't meet the requirement fails. Claude Opus 5.5, which can also advise Claude Sonnet 5.5, isn't a Covered Model.